**My `response_format` call to Claude through the OpenAI SDK came back with `finish_reason: "length"` and broken JSON. Should I patch it up, or keep retrying?**

Neither. In Claude's OpenAI SDK compatibility layer, that finish reason on a `response_format` request means the JSON may be cut off or missing entirely. Throw the output away and resend with a larger `max_tokens` or `max_completion_tokens`.

If the new attempt also finishes with `"length"`, quit resending. Compare your prompt with your schema and confirm that both call for the same keys and values. On models later than Claude 5.5, `"length"` can also signal that the response failed to match the schema.